**Q: Does `anthropics/claude-code-base-action` check whether the prompt or the checked-out code is safe before it runs?**

It doesn't. The Claude Code Base Action is a thin wrapper: it installs Claude Code and runs it with the inputs you provide, and it does not enforce any trust boundaries on its own. Its README puts the duty on whoever writes the workflow: "The caller is responsible for ensuring the working directory and prompt are trusted." Before adding the step, confirm that both the prompt text and the directory it runs in come from people you trust. If your workflow processes untrusted input such as issues, fork pull requests or external comments, use `anthropics/claude-code-action` instead.